Tribe AI's Brand Voice plugin for Claude Cowork "transforms scattered brand materials into enforceable AI guardrails," according to its README. The work has three parts. First it searches Confluence, Google Drive, Box, SharePoint, Slack, Gong and Granola to discover how a company actually communicates. Then it creates LLM-ready brand guidelines, meaning guidelines written for a language model to use. Finally it validates AI-generated content against those guidelines.